**Which periods get re-estimated in the earnings-analysis skill, and how are the revisions shown?**

Step 9 of the skill's workflow, in the earnings-reviewer plugin of Anthropic's financial-services repository, updates the financial model for the remaining quarters of the current year, for the next year, and potentially for the year after. Its template table lists revenue, EBITDA and EPS for each fiscal year, with the old estimate, the new estimate, the percent change and a brief reason. The first block, with placeholder values, looks like this:

```
                        Old Est     New Est     Change      Reason
FY2024E Revenue         $XX.XB      $XX.XB      +X.X%      [Brief reason]
FY2024E EBITDA          $X.XB       $X.XB       +X.X%      [Brief reason]
FY2024E EPS             $X.XX       $X.XX       +X.X%      [Brief reason]
```

The template repeats the same three rows for FY2025E.